A member of a Claude Team plan or seat-based Enterprise plan who uses up the allowance included with their seat would normally have to stop working. An organization can avoid that interruption for people on both Standard and Premium seats, across Claude, Claude Cowork and Claude Code, by paying for usage beyond the included limit. Anthropic calls this usage credits, and only the organization's Owners and Primary Owners can turn them on and buy them.